**How a breakdown-diagnosis run starts in Claude for Manufacturing**

These are the opening moves that the breakdown-diagnosis skill of the Claude for Manufacturing plugin lays out for Claude.

**1. Recognize the request.** The skill is meant for phrases such as "the machine is down," "what's wrong with this machine," "why does this keep failing," "diagnose this," and "which machines are hurting us most."

**2. Find the plant setup.** From the task's own folder, and never after a `cd` into the plugin, run:

```
python3 -I <this skill's folder>/../../shared/scripts/plant_setup.py find
```

Do its `setup_page_first` step, then read the profile at `profile_path` and any rate at `rates_path`.

**3. Gather the inputs.** The CMMS (computerized maintenance management system) connector supplies the asset record and the maintenance history; without it, use the asset register export and the maintenance export. The current PM (preventive maintenance) plan is listed as coming from the connector alone. The sensor window is a CSV historian export to Microsoft 365, scheduled or on-demand. The manufacturer's manual is a PDF in the M365 document library. Production context, meaning what was running, comes from `data-consolidate` output or a direct MES (manufacturing execution system) export.

**4. Put safety ahead of causes.** Any safety implication must be surfaced before any diagnosis, which is the skill's single non-negotiable ordering rule and a done-when condition. A warning such as "this guard is defeated" has to reach the technician before whatever sends them toward the machine.

**5. Fill the safety fields from evidence.** If the evidence shows none of the skill's listed safety triggers, `safety_flagged` is false and `safety_reason` says "none of the safety triggers shown". A feeling never sets the flag, and an uncertain diagnosis never excuses omitting it; an uncertain stored-energy hazard counts.